**Q: As far as I know, the Claude apps gateway applies only the first policy that matches a developer. We have people who match several. Is there any way to combine them?**

First-match is no longer the only choice. Claude Code 2.1.316, released October 31, 2026, added this setting to the Claude apps gateway:

```
managed.policy_mode: layered
```

In layered mode, every policy that matches a developer applies, not only the first. Order still counts, because each matching policy is merged over the ones listed below it. If a team policy is listed above a general policy and a developer matches both, the team policy is merged over the general one. Review the order of your list when you turn the mode on.